**`MAX_TOOL_TURNS` and the query flow**

`MAX_TOOL_TURNS` limits how many rounds of tool use a single query can take in the TypeScript client from the Model Context Protocol (MCP) "Build an MCP client" tutorial. For each query, the client adds it to the conversation and sends the conversation to Claude with the tool descriptions. Claude decides which tools, if any, to use. The client executes the requested calls through the MCP server and returns the results. That step repeats while Claude keeps asking for tools, up to `MAX_TOOL_TURNS`, and Claude's natural language response is then displayed.